**Q: How does code in a Base44 project talk to entities or backend functions? Does the Claude plugin cover it?**

It uses the base44 SDK, and the Base44 plugin covers it through the `base44-sdk` skill. The plugin's listing in the Claude plugin marketplace calls the base44 SDK "the library to communicate with base44 services". Within a project, you use the SDK to communicate with remote resources, and the listing names four kinds: entities, backend functions, realtime actors and AI agents. The plugin's description refers to this as JavaScript/TypeScript SDK development. Configuring those same resources is the job of the base44 CLI, covered by the separate `base44-cli` skill.